**Updating Ruby beta plugin code for the 2026-12-14 release**

Ruby code that calls the beta plugins API may reference types that moved on 2026-12-14. An installation setting's target stopped offering `organization_member` as a variant, and shared named types replaced plugin types formerly nested under each use. Errors and details types for `scan_failed`, `scan_pending`, `plugin_name_taken`, `skill_name_taken`, `registration_pending` and `unsupported_charset` left the beta namespace and dropped the Beta prefix. All of this came with version 2.21.0 of the Anthropic Ruby SDK.